**A letter to the engineer taking over our sandbox hosts**

Welcome to the rotation. You are inheriting the machines that run self-hosted sandboxes for Claude Managed Agents, which is in beta. A sandbox is where the agent's tool calls execute, and the worker is the process that claims work for sessions and returns the results. Four points took me a while to learn.

First, Anthropic's security boundary stops at the sandbox. If one tool execution needs to be kept away from another inside it, we build that separation, and nobody upstream does any part of it for us.

Second, session content becomes ours to manage on delivery. Conversation content and tool outputs pass through the worker, and from the moment they arrive they are outside Anthropic's data lifecycle controls. Anthropic can't enforce retention on our hosts, so keeping, redacting or deleting that data follows our own policies.

Third, don't go looking for `ANTHROPIC_ENVIRONMENT_KEY`, the environment service key, in our deployment. We use Managed Agents through a cloud platform, and in that arrangement the worker authenticates with the platform's credentials instead of that key.

Fourth, those cloud credentials must stay out of reach of tool calls, and so must the cloud metadata server. The rule is the same on every cloud platform that offers Managed Agents. Tools run with whatever permissions their process has, so whenever you change where tool calls execute, check both paths again: can a tool call read the worker's credentials, and can it contact the metadata server? The answer to each should be no before you ship the change.